After reading what was found about a slow Claude API application, the developer picks from preset options rather than facing repeated rounds of questions about limits. There are never more than four questions, their text and choices are fixed, and "(Default)" marks the first choice in each. A numeric target or anything off limits can go in the free-text answer. `/claude-api latency-optimize` asks them once, in a single `AskUserQuestion` call, and skips them when the developer wants documentation only or has gone away.